Lazy parsing of partial tool JSON input in streams came to Anthropic's TypeScript Bedrock SDK on 2026-06-18, roughly two years after tools were first supported on 2024-05-30. Between those dates, on 2025-09-17, the client received helpers named `toolRunner`. The matching `@anthropic-ai/bedrock-sdk` versions are 0.31.0 for lazy parsing, 0.10.0 for tools and 0.25.0 for the helpers.